Switching from `/v1/compliance/apps/sessions/local` to `/v1/compliance/apps/sessions/remote` will not clear a 403 Forbidden when the request carries a key of the form `sk-ant-admin01-...`. That is an Admin API key, and both session families of the Compliance API turn it away. A Claude Enterprise organization that wants to list sessions or read transcripts has to authenticate with a Compliance Access Key whose scope is `read:compliance_user_data`.